**A marketplace or plugin missing from Claude Desktop**

A name can be the reason Claude Desktop refuses a whole marketplace or leaves out a single plugin entry. The possible causes are a length above 128 characters, a first character that is not alphanumeric, or anything beyond letters, digits, dots, underscores and hyphens. For marketplaces, the reserved words `org`, `org-provisioned` and `unknown` are refused as well. In Claude Code, `claude plugin validate` labels its Claude Desktop messages as Warnings, with wording such as `is not accepted by Claude Desktop` or `is reserved in Claude Desktop`.